As a shortcut, a fitness-studio developer drops the membership system's key into a file where the billing assistant's scripts can read it. Any script the assistant is tricked into running could now send that key to an outside host or use it to read every member's record.

Claude Managed Agents (beta) treats this as a known risk: code in the sandbox, where `bash` and the file tools run, can use a credential. Three controls address it. Put credentials in vaults, which keep the secret outside the sandbox. Use limited networking to restrict the hosts that sandbox code can reach. Require approvals for risky actions.

None of these narrows what the key itself may do. The developer has to limit its permissions at the membership system that issued it.